**Q: What are the tool names Lena (Extuitive) uses to create things on Meta? I believe there's also one for reach estimates.**

You're right about the reach tool. Lena's Claude marketplace listing shows five creation tools for Meta:

- `create_meta_campaign`
- `create_meta_adset`
- `create_meta_ads`
- `create_meta_adcreatives`
- `create_meta_custom_audience`

They match the five objects that the listing says Lena can create: campaigns, ad sets, ads, ad creatives and custom audiences. The reach tool is `estimate_meta_reach`, which corresponds to the listing's statement that Lena can estimate reach. The spelling varies between names: `create_meta_adset` is singular and writes "adset" as one word, while `create_meta_ads` and `create_meta_adcreatives` are plural.